**Q: I'm on version 2.1.335 of the Claude Code extension for VS Code. I assume that's recent enough for New Look, right?**

Yes. New Look, the redesigned chat panel and sessions list in the Claude Code extension for VS Code, works in version 2.1.333 or later, so 2.1.335 qualifies. To try it, check New Look (`claudeCode.newLook`) on the User tab of VS Code settings and reload the window.

Keep the minimum version separate from a second number in Anthropic's December 7, 2026 changelog entry. Version 2.1.333 is the earliest release in which New Look works, while version 2.1.339 is the one that added further New Look features, such as commands to jump between sessions and between earlier prompts.